Linking through a Verification Portal profile and belonging to a parent organization behave differently once the terms of Enterprise Frontier Safeguards (EFS), a Claude Platform beta, are accepted. A profile link can bring activity recording to another organization, even one linked after acceptance. A parent relationship doesn't carry it upward from a Claude Console organization to the parent, or across to the parent's other organizations. Recording starts with acceptance, and customers have no off switch of their own in a Claude Console organization with EFS. The feature doing this recording is the Compliance API.